**Q: Who is the Arca Life Sciences plugin for Claude actually aimed at?**

Its marketplace listing, under the title Arca FDA, Trials & PubMed, names nine fields. Some are industries or broad areas: life sciences, pharma, biotech and drug development. Others are functions: regulatory affairs, regulatory intelligence, medical affairs, quality assurance and medical research. People in those fields can use it to search public regulatory, clinical and scientific records, such as FDA warning letters, drug labels, device approvals and published papers, with citations to original sources. It is free and needs no Arca account or API key. The listing states that what it returns is research material, not medical advice.